An esports analytics app gives coaches a button that interrupts the agent while it digests hundreds of match logs. Having sent the interrupt, the app blocks its interface until a "paused" confirmation comes back, and sometimes it waits forever.

The job is a dynamic workflow run in Claude Managed Agents (beta), and its status events are not guaranteed around an interrupt. A pause after an interrupt might not send `workflow_run.status_idle`. Likewise, a resume after an interrupt might not send `workflow_run.status_running`. Budget pauses behave differently: each resume after a pause at the session budget does send `workflow_run.status_running`.

The app should not make either event a precondition for unlocking the screen once an interrupt is involved. It can accept the event if it arrives, regard the last status it saw as possibly stale, and keep following the run until `workflow_run.status_ended`, which is always the run's last status event.